# Design Note: Building an MCP Skills Host Around the Manifest

In the MCP Skills extension (`io.modelcontextprotocol/skills`), a server describes each skill with an entry. For skills that are not declared `"dynamic"`, the entry includes a manifest that names `SKILL.md` and every supporting file by URI, SHA-256 digest and byte size. Several parts of a host's design follow from holding that manifest.

**Entry source.** The host cannot depend on `skills/list` alone, because servers MAY return listings that are empty or partial. A server MUST still answer `skills/get` for each skill it serves, and the host MUST be able to load by URI even when the skill was never listed. The loader should therefore accept a server and URI as input.

**Approval without downloads.** User approval binds to the manifest and requires no file retrieval. Prefetching is ruled out: hosts MUST NOT retrieve files ahead of need, and that includes the moments of connection, listing and approval.

**Directory queries.** When a manifest exists, the host MAY answer a directory query from it. The optional `resources/directory/read` method, callable only when the server declares `directoryRead: true`, also serves dynamic skills and other resource trees.

**Supporting files on demand.** While the skill is active, a model request for a supporting file passes through four host steps:

1. Resolve the URI within the retained manifest.
2. Fetch the file with `resources/read`.
3. Verify its byte size and digest.
4. Pass the verified content to the model with its server origin.

SDK and host support for the extension is still being implemented, so coverage should be checked for each client.